AI Fluency for students is a Claude Academy course that helps students build AI fluency skills through responsible AI collaboration. The skills are directed at three goals: learning, career planning, and academic success. It appears among the "Start here" courses of the Claude for higher education collection, next to AI Fluency for educators and Claude 101.